Where should a developer begin when a farm-management assistant reads far more than each question requires? Every Claude API request carries crop guides, dozens of tool definitions and a season of sensor readings, and growers wait before any text appears.

Input tokens can be cut in three ways. Trimming removes unused prompt parts, sends field photos at the resolution the task needs, and uses context editing to clear older conversation content on the server. Deferring uses tool search to hold tool definitions back until the model loads them, and skills to do the same for instructions. Efficient access means tools that return only the page or fields required, or code execution that queries a tabular file in a sandbox.

Any of these can add a call or add tokens elsewhere. The developer should run each against an eval of real grower questions and keep the ones the results support.